Leila, who maintains an open-source library, finds that her session-opening step in Claude Code seems to work only sometimes. It calls a tool on an MCP server to prepare project notes. The call happens after she types `/clear` or after the conversation is compacted, but never when she first opens Claude Code.

The pattern is expected for an `mcp_tool` hook on `SessionStart`. At launch the event fires before MCP servers are available to hooks, so the hook is skipped. When `SessionStart` fires again later in the session, after `/clear` or a compaction, its `mcp_tool` hooks run. Anything the session needs at launch belongs in a command hook, which runs a shell command:

```json
{
  "hooks": {
    "SessionStart": [
      {
        "hooks": [
          {
            "type": "command",
            "command": "node",
            "args": ["${CLAUDE_PROJECT_DIR}/scripts/prepare-notes.js"]
          }
        ]
      }
    ]
  }
}
```

Here `prepare-notes.js` is Leila's own script.